**My worry with bulk inbox cleanup: won't tidy-inbox bury the messages I haven't answered yet?**

According to its description, it won't. The `tidy-inbox` skill in MakeBox's Conversations & SMS for GoHighLevel plugin does its work "without hiding messages that still need an answer." The skill marks GoHighLevel conversations as read or unread and stars or unstars them, and it can act on one conversation or on many. Changes are made after approval, so the read state and stars are altered only once someone has agreed to it. A request such as "mark as read" is one of the cases it is meant for.